**Recommended wording for a wait call's answer**

The `content` of a wait answer tells Claude how its `wait` call ended. For async tools in the Claude API, on supporting models, Anthropic recommends the wording below, which the API doesn't check. A late result is output sent afterward for an earlier call.

| The message with the answer | `content` |
| --- | --- |
| Has a late result, running or final | `A result arrived.` |
| Has none, and leaves a call running | `No news. The wait ended after {seconds} seconds.` |
| Has none, and leaves no call running | `No call is running.` |

`{seconds}` is the number of whole seconds that you held the call, or `0` if you didn't hold it.